About 90 rows per SKU, multiplied by however many SKUs are in play, is the amount of data needed to see seasonal patterns and promo effects in a 90-day history. Putting that in the main agent's context would leave less room for everything else the task requires. The fix described in the StockPilot workshop is to keep the history in a separate context window and return just a small JSON. This is the argument its `forecasting` skill makes for using a forecaster subagent.